Tokens consumed and money charged are reported separately for a Claude API organization, so profiling spend takes two reads. Token counts come from `GET /v1/organizations/analytics/usage`. Charges, given in cents and not in dollars, come from `GET /v1/organizations/analytics/cost`. Whatever range of dates is chosen for one request should be repeated on the other, so that a week of tokens lines up with the same week of charges. Together these endpoints belong to the Usage and Cost Analytics API.